**Claude Security findings: severity and exploit path**

A finding in Claude Security is a reported vulnerability, and each one comes with two things. The first is a severity rating, judged against the project's threat model. The second is an explanation of how an attacker could reach the vulnerable code. Anthropic's October 21, 2026 announcement says this lets teams fix what is actually reachable first. Findings can also include a diagram of the attack path.